**Finding earlier projects after switching sign-ins**

After moving from a personal plan to an organization's Team plan, projects made under the first sign-in won't show up on their own in the old Claude Science desktop app. They remain on the computer, in the folder of that earlier sign-in. To reach them, select **Review** on the home screen banner, or go to **Settings** > **General** > **Account** and select **Review** beside **Access previously saved Claude Science work on this computer**. An admin controls this on Team and Enterprise plans when the banner is absent and the setting is grayed out.